**Q: Our company has piles of acronyms. Doesn't the glossary in the productivity plugin's memory-management skill top out at around 30 terms?**

It doesn't. The ~30 figure applies to `CLAUDE.md`, the small "hot cache" of your most common people and terms. The separate file `memory/glossary.md` is what the skill calls the complete "decoder ring", a list meant to cover everyone and every term, and the skill says it can grow indefinitely. Anthropic's memory-management skill, found in the anthropics/knowledge-work-plugins repository, has the glossary searched when something isn't in `CLAUDE.md`. A rarely used acronym can therefore sit only in `memory/glossary.md` and still be found on the second step of a lookup.